`autoUpdaterEnforcementHours` and `installedUpdateEnforcementHours` time update restarts in Claude Desktop, and a locked keychain does not delay a restart that either one times. This is the exception to a macOS change in v5.11492.0 (2026-11-12), which made automatic restarts for updates wait while the keychain is locked. That wait was limited to 72 hours at most.